Consider a team that holds an Anthropic organization and also runs Claude on Amazon Bedrock, where no such organization is needed. The team might hope to convert the one it has when it moves to Anthropic's own AWS offering, but existing organizations are not convertible. It will end up with a second, newly provisioned organization, which is what signing up produces on Claude Platform on AWS.